**Checking loaded `CLAUDE.md` files and copying long chats on the web**

Copying a long conversation can leave out messages, and in that case some cloud and Remote Control sessions now offer a button labeled Copy conversation. To find out which `CLAUDE.md` files were loaded, users of some cloud sessions can run `/memory`. Neither feature reaches every session. Version 2.1.348 added both to Claude Code on the web.